Session creation fails with a 400 error for a fitness-tracker company's new agent, and the message names a host as blocked. The only recent change was giving the agent access to the team's Linear workspace through an MCP server.

The cause lies in the Claude Managed Agents environment, which uses `limited` networking. Under that setting, an agent that declares MCP servers must have those servers permitted. Otherwise the session is refused at creation with a 400 that names the blocked hosts.

Either of two fixes works. The first is a flag on the environment:

```yaml
allow_mcp_servers: true
```

The second is to put the domain of every declared MCP server in `allowed_hosts`. With this route, each server counts: if the team later declares a Slack server too, its domain must also be listed, or session creation fails again in the same way.